**I remember hearing that Ramp put over a million lines of AI-written code into use within a month. Is that right?**

Yes, that matches the figure in Anthropic's customer story on Ramp, the financial operations platform. According to the story, Ramp implemented more than 1 million lines of AI-suggested code in 30 days using Claude Code, an AI coding assistant. The wording is "AI-suggested code," meaning code that Claude Code proposed and Ramp implemented. Elsewhere, the story describes Ramp's engineers as processing over one million lines of AI-suggested code monthly. The number sits among the story's headline results, next to 50% weekly active usage of Claude Code across engineering.